A Messages API request can describe its code execution container in two ways: as a struct that lists Agent Skills, or as a bare id string. Neither form is beta, so ordinary `client.Messages.New` accepts them. The Anthropic Go SDK names the struct form `OfContainers` and the string form `OfString`, and wraps them in `anthropic.MessageCreateParamsContainerUnion`, the value assigned to `MessageNewParams.Container`.

```go
withSkills := anthropic.MessageCreateParamsContainerUnion{
    OfContainers: &anthropic.ContainerParams{Skills: skills},
}
idOnly := anthropic.MessageCreateParamsContainerUnion{OfString: anthropic.String(id)}
```